**Avoiding repeated work across queries and sessions**

Two mechanisms save effort in a Python retrieval pipeline that sees the same queries again and is restarted often. A dictionary called `query_cache` improves efficiency when a query recurs, and a pickle file at `./data/{name}/summary_indexed_vector_db.pkl` preserves the database on disk for fast loading in a future session. Both are features of the summary-indexed vector database, which embeds chunks with their Claude-written summaries, in Anthropic's Claude Cookbook guide on retrieval augmented generation (July 2, 2024).